A developer who wants to run Claude Managed Agents on a self-hosted server first needs access. If a Claude Console organization that the developer belongs to already has it, signing in to the Console and switching to that organization is the step to take. Otherwise, the people to contact are the Anthropic account team, who handle access requests for self-hosted Claude Managed Agents.